Deferred tools are tool definitions in a Claude API request that carry `defer_loading: true`, so the tool search tool loads them into context only when Claude discovers them. Their number is capped at 10,000 for each request. The limit is counted per request and applies to the tools that have the deferred flag set. A request with 9,000 deferred tools is within the maximum, while one with 11,000 is over it.